Developers who need to modernize an SAPUI5 or OpenUI5 application can find a plugin for that job in the claude.com plugin marketplace. It handles work such as replacing deprecated APIs, eliminating global namespaces and updating the manifest, and its listing calls it "a complete toolkit for modernizing SAPUI5 and OpenUI5 applications." The plugin's name is UI5 Modernization.